`human_review_exemption`, along with `storage`, is a feature involved in two causes of the 400 approval errors (such as `storage_not_approved`) that a workspace with Enterprise Frontier Safeguards (EFS) on can return. If one of the pair still shows `inactive` after a few minutes, the platform applies the fix for an inactive feature, which begins by checking for a mark made under only the zero data retention (ZDR) terms. If both are `active` and refusals persist a few minutes later, the platform asks its Anthropic account team.